Six named components come with one Claude marketplace plugin for mapping and improving company operations, in addition to its connector. In the order that the listing gives them, they are consult, help, map, plan, scope and start. All six belong to FDE App, whose marketplace page is claude.com/marketplace/plugins/ai-operations-consultant.